**Finding the project-level encryption key for each region**

Requests to Claude on Google Cloud's Agent Platform fall under the project's customer-managed encryption key control when they name no user profile, or when the profile they name lacks its own key for that project. The keys in this control live in your Google Cloud KMS and are set region by region. To read them, call the Claude API beta endpoint `GET /v1/organizations/providers/google/projects/{project_number}/data_controls` and look at the response's `cmek` field.